New data has arrived, and a regulatory writer must mark up a submission summary so that colleagues can see every edit. Her manager also wants one slide on what is still missing. She would prefer to stay in the Microsoft apps where her team already works.

Anthropic's Claude Science product guide lists Claude for Microsoft 365 as best for in-place drafting, redlining and review across the Microsoft suite, with medical writing, regulatory and clinical operations staff as primary users. Redlining means marking edits visibly. In the guide's example, a regulatory writer can redline a Module 2 summary with tracked changes and turn the gap analysis into a slide without leaving the app. The guide's sample request reads: "Redline Module 2.5 against the new nonclinical data and produce a change summary for the submission team."